Henrik, who maintains the build pipeline, reviews a test suite for an inventory plugin for Claude Code. He notices that Claude looks up stock levels without anyone having granted that tool, but never manages to place an order.

This is the default behavior of `claude plugin eval` (Claude Code v2.1.269 or later). Claude Code registers substitute MCP servers under the plugin's own server names. On a substitute, a tool with a mock file, such as `evals/mocks/<server>/<tool>.md`, answers from that file and is allowed without an `--allow-tools` grant. A tool with no mock file isn't available to Claude at all. The lookup tool has a mock and the ordering tool doesn't, so Henrik adds a file for the latter.

Substitute servers don't sandbox the plugin, which still runs as the person who launched the command.